**The `delta` of `message_delta` in a refused Claude API stream**

The `delta` object of the `message_delta` event is where a streamed Claude API response delivers `stop_reason` and `stop_details`. For a refusal, `stop_reason` there is `"refusal"`, and `stop_details` holds fields such as `category` and `explanation`. Any blocks streamed before the refusal are incomplete and should be discarded. This excerpt shows the `delta` for a refusal with no named category:

```json
{
  "delta": {
    "stop_reason": "refusal",
    "stop_details": {"category": null, "explanation": null}
  }
}
```